Why might a cost search on a Claude app finish without finding its cheapest good configuration? One route runs like this: the search begins at a lower model tier, the eval shows acceptable quality, the cost is high, and nothing in that result prompts a move up. Meanwhile the next tier at low effort could deliver better results for less money, yet it never gets a run. This gap is the blind spot of the bottom-up model × effort sweep, and a single next-tier-up-at-low probe removes it.